HIPAA eligibility does not extend to context editing, the beta Claude Platform feature that clears tool results and thinking blocks from conversation history on the server. Its HIPAA status is "Not eligible." Zero data retention (ZDR) is handled differently: context editing is eligible for it, with the exception that restrictions apply to Covered Models. The two statuses are listed separately and have opposite answers, so ZDR eligibility should not be read as HIPAA eligibility for this feature.